Any Google Sheets spreadsheet that a user can edit is one that Claude's spreadsheet agent can work with, once the user has granted access to their own Google Sheets. That grant is made by authenticating through OAuth. This is the access arrangement of Autosheet, a plugin from Talarian that is listed in the Claude marketplace.